The Data Extraction Checklist in the SEC Filings Data Extraction Reference (3-statement-model skill, Anthropic's anthropics/financial-services repository) covers more than collecting the three statements. It calls for identifying the reporting currency and the scale, such as thousands or millions. It also asks for the debt maturity schedule from the notes and for depreciation and amortization (D&A) detail or useful life assumptions. Finally, any non-recurring or one-time items are to be noted so they can be normalized.